Two engineers disagree about a faster configuration for their Claude-powered code review bot. It scores measurably below the baseline on their eval, but it clears the quality floor that the team lead named when the speed work began. One engineer wants to reject it, since their hill-climbing loop (change, rerun the eval, repeat) normally demands quality within noise of baseline.

When latency is the goal, the latency optimization rules take priority over the loop's own. The bar that counts is the one the user set for the latency work, so this configuration passes on quality. "Within noise of baseline" and the latency bar are the same thing only when the user gave no bar at all. Two further pieces of the latency procedure also apply: the tasks it sets aside, and its final re-run. The team still owes both.